**The thinking default: Claude Opus 4.x compared with Claude Opus 5.6**

Thinking is opt-in on Claude Opus 4.8, 4.7, 4.6, 4.5 and 4.1: a Messages API request has to ask for it, or it stays off. Claude Opus 5.6 has it on for each request, including one that has no `thinking` field. As a result, the content of any Claude Opus 5.6 response may begin with `thinking` blocks ahead of the `text` blocks, even for code that never mentioned thinking.